The product team at a software vendor has built an alert-triage tool on Claude for its own analysts, and sales now wants to offer it to customers. The company is already approved for Anthropic's Cyber Verification Program (CVP), the program that lets verified security professionals work with fewer interruptions from cyber safeguards. That approval covers internal use, meaning work on the vendor's own code, products, and infrastructure. Selling the tool changes the category. CVP defines external use as security work for your customers, or a product they use, and external use needs its own approval on top of the internal one. The vendor applies for it in the Verification Portal (portal.anthropic.com/programs), which is possible once the organization is approved for a CVP tier. A second customer-facing product or service would need another approval.